**Q: A colleague says `state` belongs in Zoom's Device Flow as well as in User OAuth. True?**

Your colleague matches the Zoom plugin's guidance. The first best practice in the plugin's OAuth state-parameter guide, published in the partner-built section of Anthropic's knowledge-work-plugins repository, is to always use `state` for User OAuth and Device Flow. Both flows are named explicitly. The `state` parameter is a random value that prevents Cross-Site Request Forgery (CSRF) attacks in OAuth flows: the app generates it before the redirect and stores it, Zoom includes it in the callback, and the app rejects the request if the returned value doesn't match the stored one.